Ask Analytics, the connector between Claude and Rystad Energy's analytics library, works from questions asked in plain language. The user asks, and Claude finds the most relevant Rystad documents along with their dates and references. According to the connector's marketplace listing, this means answers are grounded in Rystad analysis rather than general web content.